**Provision once, reuse in every agent session**

Setup that many agent sessions share is a fit for infrastructure as code, because it is created one time and persists from session to session. For Claude Managed Agents that covers agents, environments, vaults with their credentials, skills, memory stores with their memories, and scheduled deployments. Terraform places all of it in the workspace where the provider acts, which on the Claude API is generally determined by the credential. The Anthropic Terraform provider groups these types, most of which call beta APIs, as its Managed Agents resources.